**Q: I assumed a `k12-lesson-plan-creation` history plan repeats the full wording of the state standard wherever it comes up. Does it?**

It doesn't. In a social studies lesson from this Anthropic skill, the standard is quoted verbatim exactly once, in a `special` callout within the opening "At a glance" section. Everywhere else, standards appear by code plus a short gist. "At a glance" also gives the grade band, the time, the materials with each item named plainly, and the lesson's focus within the C3 inquiry design framework in plain words, such as "C3: evaluating sources and using evidence". A one-line lesson arc names the phases with their minutes, for example "Hook 5 -> source work 20 -> discussion 15 -> exit 10", so the lesson's shape is visible before any detail.